`max_input_tokens` is the Claude Models API field that gives a model's context window as an integer. It is easy to confuse with `max_tokens`, which sits on the same model object and reports something else, the maximum number of output tokens. Claude Opus 4.8 shows the gap between the two values in this Anthropic Python SDK example, where `client` is a client instance:

```python
m = client.models.retrieve("claude-opus-4-8")
m.max_input_tokens  # 1000000, the context window
m.max_tokens        # 128000, the output limit
```